**The test slice in a preserved-thinking migration**

The test slice is the group of captured conversations replayed against the Claude API to see where preserved-thinking models (Claude Fable 5.2, for example) lose earlier `thinking` blocks. It is the same set recorded to find the edits, and ten to thirty conversations suffice. If the product has these features, the slice includes one conversation that runs long enough for compaction or truncation, one where a plugin or tool connects mid-session, and one resumed from storage or after a restart.